**When a Claude browser tool call gives x and y, what are those measured against? I assumed they line up with a screenshot of the viewport.**

Your assumption holds. In the browser toolset of the Claude Messages API, such a point is a `BrowserCoordinateTarget`, and it is expressed in viewport pixels, the same frame as a full-viewport screenshot. The object has three fields. `type` is always `"coordinate"`. `x` counts pixels from the left edge of the viewport, and `y` counts pixels from the top edge. Each number has a minimum of 0, so negative values fall outside the schema.

```json
{"type": "coordinate", "x": 200, "y": 75}
```

That example is 200 pixels in from the left and 75 pixels down from the top.